**Avoiding errors and keeping the watermark with one change**

A single edit to OpenAI SDK code addresses two separate risks on Anthropic's OpenAI SDK compatibility layer. One risk is output that might lack the text watermark, which can happen on some models when sampling values differ from the Claude API's default. The other is a 400 error from Claude 4.7 and later models and Claude Mythos Preview, triggered by a `top_p` that isn't `0.99` or a `temperature` under 1. The edit is to remove both `temperature` and `top_p` from the request.